Ravi is migrating six services to a new logging library. He has been starting remote Claude jobs one at a time and tracking them in a spreadsheet, which is already out of date.

A project in Claude Code replaces the spreadsheet. When one body of work needs many cloud sessions (Claude Code sessions that run on cloud infrastructure), a project has Claude start them and keep track of them.

One setup requirement affects Ravi. He connected GitHub by running `/web-setup`, which sends his local `gh` CLI token to his Claude account and works whether or not the Claude GitHub App is installed. Projects are stricter: threads in a project need the Claude GitHub App installed on each repository they clone, whichever method was used to connect GitHub. Ravi has the app installed on all six repositories before starting.